**Q: Total beginner here. What is the "tool runner", and how can I tell from a trace how many API requests it made?**

The Messages tool runner is a helper in the Anthropic SDK that executes your tools and passes their results back to Claude. To count its requests in an OpenTelemetry trace, be careful with the span name `anthropic.messages.create`, because each request uses it twice when SDK tracing and API tracing are both set up. The SDK records a CLIENT span for the request, and the Claude API records a SERVER span of the same name inside it.

Count one kind only. A run with two requests shows four `anthropic.messages.create` spans: two CLIENT spans, each holding one SERVER span.